One setup tops the timing chart for a code-review bot on the Claude API, and the maintainer is ready to announce it. A colleague notices that its review quality slipped and its cost per task rose.

In a measured latency search, a staged comparison of many speed changes on an eval, being fastest is not enough to become a result. A configuration (one mix of model, effort and thinking) is judged together with the combination of other changes switched on with it, and the pair must pass three tests:

- It clears the quality bar according to the decision rule written down for the search.
- It holds any limit placed on the second wait, the one not being optimized.
- It sits within the cost limit per task.

Only setups passing all three are eligible, so the maintainer ranks by speed among those alone.